**How quickly did N26 get its Claude projects up and running?**

Carolina Tavares, Lead Product Manager at the European digital bank N26, summed it up this way in Anthropic's customer story: "Deployment was rapid." For some opportunities, the N26 team went from initial implementation to testing after only 1-2 weeks. That timing applied to some projects rather than all of them, and it measures the time to reach testing. The story credits the pace to Claude's performance and straightforward integration.